# A pairing session: calling Claude from a C# service on Azure

Two developers are adding the Claude API to a C# service that runs on App Service today and will move to Azure Kubernetes Service (AKS). They are using Workload Identity Federation, in which a Microsoft Entra token stands in as proof of identity.

**Ines:** What happens on the wire?

**Tomas:** There are three moves. The service obtains an Entra token for its identity, trades it at `POST /v1/oauth/token` for an Anthropic access token, and sends Claude requests with that access token.

**Ines:** So I write the exchange and a refresh timer.

**Tomas:** You write neither. Give the Anthropic SDK its identity token option and it runs the exchange and the refresh loop. Where the option takes a token provider, the SDK invokes it again for every refresh.

**Ines:** I searched for `identity_token_provider`.

**Tomas:** That is the Python spelling. C# calls it `IdentityTokenProvider`. Our Go services would use `option.WithFederationTokenProvider()`, Java has `IdentityTokenConfig`, and Rust has `.identity_token()`. TypeScript's is `identityTokenProvider`, while PHP's is the shorter `identityProvider`.

**Ines:** For the Entra token, do I call the `IDENTITY_ENDPOINT` URL that App Service exposes?

**Tomas:** Not here, because this service already depends on the Azure Identity client library. In that case, use `DefaultAzureCredential` with the scope `api://<APP_ID>/.default` instead of calling `IDENTITY_ENDPOINT` or the VM metadata service (IMDS) yourself. `<APP_ID>` is the client ID of the app registration for the Claude API audience. Supply the resulting token through `IdentityTokenProvider`.

**Ines:** Does the library still work after the move?

**Tomas:** It selects the right endpoint on every Azure platform, and that includes AKS with Entra Workload Identity.